**Where does the model name go when I call Claude with plain Boto3?**

*I don't want another dependency, so I'm using Boto3 against Amazon Bedrock. I was about to put the model in the JSON payload. Is that right?*

No, the model belongs in the `modelId` argument of `invoke_model`. The JSON body carries `max_tokens`, `messages` and `anthropic_version`, which you set yourself. Create the client for the `bedrock-runtime` service:

```python
import boto3
import json

bedrock = boto3.client(service_name="bedrock-runtime")
body = json.dumps(
    {
        "max_tokens": 256,
        "messages": [{"role": "user", "content": "Hello, world"}],
        "anthropic_version": "bedrock-2023-05-31",
    }
)

response = bedrock.invoke_model(
    body=body, modelId="global.anthropic.claude-opus-5-6"
)

response_body = json.loads(response.get("body").read())
print(response_body.get("content"))
```

To get the reply, read the response's `body`, decode it with `json.loads`, and look at `content`. Claude Opus 5.6 is classed as a Covered Model, so confirm that you meet its data retention requirement before calling it.